Priya runs a small internal research bot in Docker and worries that every restart will wipe her analysts' conversations. Her stopgap is pasting old transcripts back into each new prompt.

The Docker tier of the Claude Cookbook notebook "Hosting your agent" (published May 22, 2026) avoids that. It hosts a Claude Agent SDK research agent in a container, and the SDK writes each session (prompt history, tool calls and results) to disk. A volume mount preserved `/data`, so the conversation outlived the restart:

```bash
cd hosting/docker && docker compose restart && sleep 3
curl -N -s -X POST http://localhost:8000/sessions/demo-1/messages \
-H 'Content-Type: application/json' \
-d '{"prompt":"Summarize what we have discussed so far."}'
```

In the notebook's run with `claude-sonnet-4-6`, the reply summarized both earlier turns: the three AI agent trends and the deep dive on context engineering. Priya can mount `/data` the same way and run this check herself.